**`!scheduled` with a channel mention or ID**

```text
@Claude !scheduled #other-channel
```

Adding a channel mention or a channel ID to Claude Tag's `!scheduled` command lists the routines (scheduled jobs, watched channels, and other standing work) of that Slack channel instead of the current one. Two conditions apply: you must be a member of the named channel, and it must belong to your organization. The list arrives in a reply that only you can see, so people in the channel where you asked aren't shown it.